**Tool changes lost after a compaction**

If a tool added mid-run under the `inline-tools-2026-09-15` beta disappears from the model's view after the conversation is summarized, or a removed one returns to it, the model may have reverted to the original `tools` list. The Anthropic TypeScript SDK's `BetaToolRunner` gives no notice, because it can't detect the reversion. Repeating the `addTools()` or `removeTools()` call once the compaction is over puts the change back. The cause is uncommon: a compaction response that arrives without `tool_changes` although the summarized messages changed tools.